Locking the accounting period in the ERP/GL (general ledger) system happens on the last of five close days in the schedule from Anthropic's finance plugin, the same day the financial statements become final at the hard close. Final adjustments arising from management review are posted that day. Stakeholders also receive the financial reporting package, actual results feed into updated forecasts, and the team runs a retrospective on the close to find process improvements. The `close-management` skill in the knowledge-work-plugins repository names this stage Close Day 5, or T+5.